**If only my product manual block is flagged for caching, are the instructions above it processed fresh every time?**

They are cached too. Prompt caching in the Claude Messages API works on prefixes, so a `cache_control` breakpoint covers its own block and what precedes it. With instructions first and the full document second, the marker on the document caches the whole system message. The question in `messages` comes after the breakpoint and stays uncached, so it can change on each call. In the Python SDK:

```python
client = anthropic.Anthropic()

response = client.messages.create(
    model="claude-opus-5-6",
    max_tokens=1024,
    system=[
        {"type": "text", "text": "You answer questions about the manual below."},
        {
            "type": "text",
            "text": "[Insert full text of the product manual here]",
            "cache_control": {"type": "ephemeral"},
        },
    ],
    messages=[{"role": "user", "content": "How do I reset the device?"}],
)
```